**Foundation Models framework and on-device models**

Apple's Foundation Models framework, which gives Swift developers native access to models, can be used to tap Apple's on-device models. These models suit fast, local tasks, and summarization and extraction are the two examples Anthropic gave when it announced Claude support for the framework on June 8, 2026. Requests needing more complex work can instead be handed to Claude through Anthropic's Swift package.